**Q: How does initiating-coverage handle sales approach and per-customer profitability?**

Both are in Step 2 (Business Model Analysis) of the company research task of the initiating-coverage skill, part of the equity-research plugin in Anthropic's anthropics/financial-services repository. The sales approach is documented as go-to-market, which covers direct sales vs. channel partners, sales cycle length, customer acquisition strategy and distribution model. Per-customer profitability falls under unit economics, with four measures: LTV/CAC (customer lifetime value relative to customer acquisition cost), gross margins, net revenue retention and payback periods. The LTV/CAC figure carries a condition, since it is identified only if available.